**Any tips for handing a whole goal to Claude Duet? First time delegating to an agent.**

Four habits help when you delegate a goal to Claude Duet, the proactive agent:

1. **Share your intent.** Spell out the result you want and explain why it matters.
2. **Keep the goal current.** If your objective or priorities change, tell Claude Duet.
3. **Check the work.** Look over the plan first, and later measure the results against your goal.
4. **Give feedback.** Say what went well, what should be different next time, and your reasons. That explanation helps Claude Duet understand the goal better.

Only the first habit belongs to the opening message. The other three continue for as long as Claude Duet is working toward the goal.